**What goes in the sandbox credentials file, and where does it live?**

*I have a Linked billing customer's access token and need the exact path and JSON shape for an agent's sandbox.*

The path is `<config_dir>/credentials/<profile>.json`: a file named for the profile, inside a `credentials` directory under the config directory. It holds three fields, shown here as the Python dict that gets dumped to JSON:

```python
body = {"type": "oauth_token", "access_token": token, "expires_at": expires_at}
```

`token` is the customer's OAuth access token, which can bill only that customer, and `expires_at` is its expiry time as an integer in Unix seconds. Check the remaining lifetime before writing: the token must have more than 30 seconds left before `expires_at`. Linked billing is part of Claude Platform OAuth, which is in beta.